**Memo to finance: how to read our Claude API savings forecast**

You asked why engineering's forecast for the Claude API line item has two columns, "expected" and "confirmed", and why it is not stated per token. This memo explains both choices.

**The unit.** We track cost per completed task, that is, everything we pay to get one job finished. Price per token can mislead, because a more expensive Claude model may finish in fewer turns and end up as the cheaper option. A proposal to move to a lower-priced model is therefore not automatically a saving.

**The "expected" column.** These entries draw on runs that Anthropic has published. They tell us which way a lever moves cost and roughly how far. They are not guarantees, and they should not be booked as commitments.

**How fresh the inputs are.** Per-model figures shift with each Claude model release. Before we size any saving, we fetch Anthropic's Pricing page and its Cost Optimization page. The cost guide in the claude-api skill, which we use to run this work, quotes some measured figures of its own. When a fetched page disagrees with one of those figures, we use the page's value.

**The "confirmed" column.** An entry moves here only after validation on our own workload. We have an eval, a fixed test of output quality for our Claude calls. Engineering makes one change, runs it against the eval, and either keeps it or reverts it. Repeating this loop is what converts a published estimate into a figure that is true for us. Since changes are tested singly, the confirmed column fills in row by row rather than all at once.